**Q: OK, my agent finds skills and parses them. Next I paste every skill's full instructions into the prompt so the model can use them, yes?**

No. The step after discovery and parsing is disclosure: an Agent Skills client tells the model which skills exist without loading their full content. This is tier 1 of progressive disclosure, the three-tier loading strategy that skills-compatible agents follow.

At tier 1 the model gets a catalog of each skill's name and description at session start, roughly 50-100 tokens per skill. The full `SKILL.md` body is tier 2 and loads only when a skill is activated. Scripts, references and assets are tier 3 and load when the instructions reference them. An agent with 20 installed skills therefore doesn't pay for 20 full instruction sets upfront.